Remote Control lets you continue a local Claude Code session from the Claude app for iOS or Android, using a claude.ai account. Start a session on your computer with:

```bash
claude remote-control
```

For a session that's already open, run `/remote-control` inside it. Then connect from the phone in one of two ways. You can scan the QR code that the terminal can display, or you can open the Claude app, tap **Code**, and pick the session from the list.